A platform engineer at a freight brokerage runs agents on Kubernetes with internet access blocked. An upgrade is scheduled, and she wants to know beforehand whether sandbox pods will refuse to boot.

Self-hosted Claude Managed Agents sandboxes run startup checks: a sandbox doesn't start if it can connect to an address that should be blocked. Before upgrading in `closed` or `gateway` egress mode, she can run these tests by hand. She picks a running sandbox pod in which no session has run a command, then tries each address and port that her mode checks, such as `1.1.1.1` on ports 53, 80 and 443:

```bash
kubectl -n cma exec <pod-name> -c worker -- nc -z -w 3 <address> <port> && echo reachable
```

Printing `reachable` means the startup check would fail. A blocked address yields only an exit code from `kubectl`. An error about the pod or `nc` itself means the test didn't run.